**Q: Our team is on AWS too. How did Braintrust access and monitor Claude?**

Braintrust's tech stack runs in the Amazon Web Services (AWS) environment, and the recruiting platform could reach Claude models through Amazon Bedrock. Emma Teng, Head of AI and Data at Braintrust, said in Anthropic's case study: "Our overall tech stack is in the AWS environment. So being able to access Claude models in Amazon Bedrock was a great advantage." The Braintrust team found Claude easy to deploy, and it used AWS tools like CloudWatch for monitoring and troubleshooting.